**A note to a teammate joining our Go services from Python**

Welcome aboard. You've listed Claude Managed Agents resources (beta) from Python for months, and a few habits need adjusting before you touch our Go code.

In Python you wrote this and received every session:

```python
for session in client.beta.sessions.list():
    print(session)
```

That works because the Python SDK, like the TypeScript one, auto-paginates when you iterate the list result. It keeps requesting pages by following the `next_page` cursor in each response. Go behaves differently, as do the other SDK languages. Iterating what `client.Beta.Sessions.List` returns gives you a single page. Each of those SDKs does ship an auto-paginating iterator, but you reach it through a separate method, so look for that whenever you want the whole list.

The direction of travel is the same in every language: the iterator goes forward and never back. Our support console has a back control for sessions, and it is written by hand. It reads `prev_page` from the `GET /v1/sessions` response and sends that cursor as the `page` parameter of a new request. On the first page the value is `null`, and we disable the control. Please don't promise a back control for agents or vaults, because sessions is currently the only Managed Agents list with backward pagination.

One more trap sits in our repository. The helper that walks `page`/`next_page` cursors is useless for Message Batches, Models and several Admin API endpoints. Those accept `after_id` or `before_id` and answer with `has_more`, `first_id` and `last_id`, and they have their own helper.